`region:` and `projectId:` are the named arguments given to `Vertex\Client::fromEnvironment()`, the entry point for Claude on Google Vertex AI in the Anthropic PHP SDK. `'global'` is one example of a region value, and `projectId:` receives the ID of the project. The file imports the namespace with `use Anthropic\Vertex;`, and the `google/auth` package must be installed with `composer require google/auth`.

```php
use Anthropic\Vertex;

$client = Vertex\Client::fromEnvironment(
    region: 'global',
    projectId: 'my-project-id',
);
```